The model ID `claude-opus-5-5` appears in the URL, directly before `:rawPredict`, in the Claude Messages API example for Google Cloud (Google managed). The JSON request body of that example has no `model` field. Its body begins with `anthropic_version`, `max_tokens` and `messages`, and the address alone says which model answers.

```
https://aiplatform.googleapis.com/v1/projects/$ANTHROPIC_VERTEX_PROJECT_ID/locations/global/publishers/anthropic/models/claude-opus-5-5:rawPredict
```